# Design note: what a transparency log verifier stores locally

A custom verifier for the Access Transparency transparency log (beta, available to eligible customers through the Compliance API) handles checkpoints, full tiles and partial tiles. Each needs its own storage rule.

**Checkpoints go in durable storage.** A checkpoint is the signed statement that commits to the log's entries at a given tree size. The API serves no historical checkpoints, and each consistency proof runs to whichever checkpoint is the latest published. Any checkpoint the verifier wants to compare against later must therefore be one it kept when it was served.

**An empty starting state is a special case.** When the stored checkpoint has tree size 0, the verifier adopts the latest checkpoint without requesting a consistency proof. The empty log is extended by every log, so no proof is needed.

**Full hash tiles go in a cache.** Hash tiles, read from `GET /v1/compliance/transparency_log/tile/{level}/{index}`, are `application/octet-stream` bodies of concatenated SHA-256 hashes, 32 bytes each. They let tlog-tiles clients work out proofs themselves. Once full, a tile is immutable, and it is served with `Cache-Control: private, max-age=604800, immutable`.

**Partial tiles are not stored.** Growth of the tree supersedes them, and their header is `Cache-Control: private, no-store`.

**The fetch layer owns the partial-to-full fallback.** After a tile fills, asking for its earlier partial form can produce `404` while the full tile is available. The tlog-tiles specification makes recovery the client's responsibility. A standard client already retries with the full tile, and a hand-written fetcher has to implement the same step.